A gate that returns after being clicked in the assistant-ui × Claude Managed Agents quickstart shows that `/confirm` failed and the UI undid its optimistic update; reading the response body reveals the actual error. If approving has no effect at all, suspect duplicate servers on port 3000 (`lsof -ti:3000 -sTCP:LISTEN`) or a race, visible as a 400 on `/confirm`, and re-open the chat so the current `requires_action` stop is folded again. Avoiding the race requires all confirmations in one `events.send`. Sending them separately can yield `400 no non-archived thread is waiting on tool_use_id`.